The `k12-lesson-plan-creation` skill, from Anthropic's anthropics/k12-teacher-skills repository, delivers its work in a single output turn. The lesson plan, the student materials and the teacher observation template all arrive as documents that the teacher can edit and print. Their format depends on the conversation: when it can make Design pages, the skill produces Claude Docs and Design pages, and otherwise it produces Word documents.